`fill-empty-fields` belongs to the Contact Manager for GoHighLevel plugin, made by MakeBox AI for Claude. The skill finds GoHighLevel contacts with missing or broken data, meaning no email, phone, name, city or owner. It then fills in values that the person gives, and it does so after approval. Its description suggests using it when someone asks who has no email or phone.